Claude Chat, Cowork, and Claude Code are the three places from which a user can build, run, and manage Make automations and AI Agents, with each automation or agent connected to the apps and data it needs. That capability is what the Claude marketplace listing claims for the plugin named Make, found at claude.com/marketplace/plugins/make.